Samuel does purchasing for a restaurant group and has an assistant comparing supplier prices across several open pages. Partway through, he wants a plain inventory of what is open: which pages, at which addresses, and how to refer to each one.

The browser toolset in the Claude Messages API answers this with `list_tabs`. Its input type is `BrowserListTabsInput`, and it lists all open tabs, giving each tab's tab_id, title and URL. The title and URL tell Samuel which supplier a tab shows. The tab_id is the identifier other browser tools take: `close_tab` closes the tab with a given `tab_id`, and tools such as `left_click_drag` accept an optional `tab_id` for the tab to act on. A call to this tool appears as a tool use block with `name: "list_tabs"` and `toolset_name: "browser"`.